**Reviewing our logs, I see `external_key.recovered` for a key that never had an `external_key.failed`. Is that a bug on Anthropic's side?**

It's an expected sequence. Either encryption key event in Claude's organization webhooks (beta) can be missed, so a recovery may show up with no failure before it. The reverse gap is possible too, giving you `external_key.failed` twice in a row. Write the handler to accept both patterns.

Since events can go missing, they shouldn't be your only signal that a customer-managed encryption key (CMEK) has failed. Add two more:

- Alerts on the three Messages API errors: `cmek_key_disabled`, `cmek_key_network_blocked`, and `cmek_key_unreachable`.
- A job that catches up on missed events at a regular interval.